**Engine activity doesn't hold off the unattended limit**

On a Linux SSH host that limits how long Claude Code runs with no Claude Desktop connection (version 6.6395.0 or later on each device), a busy engine gets no extra time. The count keeps advancing, unpaused and not reset, through any turn that the engine begins on its own, and work still in progress at the limit is cut off when the engine ends. A scheduled `/loop` task is one example of such a self-started turn.